**How the Browser Use Demo's test cases are split across files**

About 300, about 150 and about 50 test cases are the counts that the test README of the Browser Use Demo, in Anthropic's claude-quickstarts repository, lists for its three test files. The roughly 300 cases target the MessageRenderer class and sit in `test_message_renderer.py`. The roughly 150 helper function cases are in `test_streamlit_helpers.py`, and the roughly 50 end-to-end integration cases are in `test_integration.py`. Fixtures and mocks shared among them come from a fourth file in the `tests/` directory, `conftest.py`.